One tool is all that the Claude marketplace listing names for the Yelp plugin, which lets Claude users search for local businesses and view results powered by Yelp. Although the listing describes several activities, including quote requests for service professionals and table booking for supported restaurants, its tool list has just this entry:

```
yelp_search_local_businesses
```